"Why did my change win on one row and do nothing on the next?" asks Tom, who owns a parks department's organization in Claude for Government. He edited two settings on the Config page the same afternoon, and only one took effect over the tenant's value.

Each Config setting has a fixed kind, which decides how its values combine across the chain of levels running from the Anthropic default down to organization group settings. There are four kinds:

* **Simple value**: replaced at each level, and the most specific level that set it wins.
* **Restriction**: levels below the tenant can tighten it but not loosen it, and values set below a lock don't apply.
* **Collection**: entries accumulate from each level.
* **Product switch**: turns a whole product on or off, and an administrator's off can't be undone at a lower level.

Tom's ignored edit was an attempt to loosen a restriction.